A regional newspaper wants Claude to suggest headlines inside its PHP editorial tool. The team has a workspace for Claude Models on Google Cloud (Anthropic managed), and the developer needs to tell the code which workspace to use. An internal example uses `Anthropic\Vertex\Client`, but that class is for the Google managed offering.

The Anthropic managed offering is handled in the Anthropic PHP SDK by `Anthropic\GoogleCloud\Client`. This client is in beta, and it requires `google/auth` as a soft dependency. The developer can name the workspace in the constructor:

```php
// $workspaceId holds the newspaper's workspace ID
$client = new Anthropic\GoogleCloud\Client(workspaceId: $workspaceId);
```

Alternatively, the workspace can come from the `ANTHROPIC_GOOGLE_CLOUD_WORKSPACE_ID` environment variable. That option suits the newspaper if the developer would rather keep the ID in server configuration than in the editorial tool's code.